The reusable QA-check skill described in Anthropic's sample prompt, from the Education Report "How people check Claude's work," outputs a visual scorecard published as an artifact rather than a text report. A verdict at the top names the single most important fix. A one-row strip shows each question's status as pass, fail, or flagged, followed by one row per question with status, quoted line, and one concrete fix. Claude's chat reply after a run is two lines, the verdict and the counts. The user reviews the skill before it runs once on their example.